The **Risk detection** page in self-hosted Claude Managed Agents shows administrators the cost of the last completed check. A check is a run of risk detection, the feature that reviews agent sessions by calling Claude Haiku 5.5 through the server's inference provider. The figure on the page refers to the most recent check that finished.